**Q: I figured listing the default Zoom Rooms background images would need a separate scope from listing the regular library contents. Does it?**

It doesn't. The granular OAuth scopes reference in the Zoom plugin for Claude maps both calls to the same scope, `zoom_rooms:read:background_library_content:admin`. That scope appears against three endpoints under Zoom Rooms Content: "Get Zoom Rooms background image library content", "List Zoom Rooms background image library contents" and "List default Zoom Rooms background image library contents". It is listed only with the `:admin` suffix. Getting or listing background library folders is mapped separately, to `zoom_rooms:read:background_library_folder:admin`.